**Can Claude turn one blog post into content for several channels, or do I have to write each version separately?**

You don't have to start over for each channel. On Claude.ai, you can give Claude a single piece, such as a blog post, a whitepaper or a presentation, and ask it to reshape that piece into several formats for different platforms and audiences.

The work is split between you and Claude. You supply the core ideas and the strategic thinking. Claude adjusts format and tone for each destination: the tone that works on social media, the brevity that an email subject line needs, the conversational style of a podcast. Across all versions, the core message and your brand voice stay consistent.